`hours-ladder.md` is a reference file of the `quote-build` skill in Anthropic's Claude for Manufacturing plugin, published in the GitHub repository anthropics/claude-plugins-official. Its opening rule is that every machine hour on the internal quoting sheet says where it came from. The file justifies this with an example: an estimator handed "op 20: 9.5 min/pc" has no way to tell whether that number was read off a current routing or produced by Fusion with library feeds, and those two origins deserve very different amounts of trust.